**`api/webhook.ts` in the claude-quickstarts Vercel demo**

`api/webhook.ts` is the Vercel Function in the Vercel self-hosted sandbox demo of Anthropic's claude-quickstarts repository. It receives Anthropic's `session.status_run_started` webhook and verifies it with `client.beta.webhooks.unwrap()`. It then drains the work queue of the self-hosted environment. Each session it claims goes through four steps: the function acks it, creates a Vercel Sandbox, uploads `runner/runner.mjs`, and starts that runner detached.